**Q: I'm fairly new to the Claude API and my prompts have gotten really long. Every so often the prompt cache misses, and I end up staring at two huge requests trying to spot what's different. Is there anything that will just tell me?**

Cache diagnostics on the Claude API is built for this problem. It compares consecutive requests and finds where the prompt prefix, the opening stretch of the prompt, diverged between them. With that location in hand, you can see why the cache missed instead of guessing what changed somewhere in a long prompt. Anthropic has announced that the feature is out of beta, and you opt in by including the `diagnostics` object on your Messages requests.